**The meaning of `null` in a refusal's `category` and `explanation`**

`null` in both `category` and `explanation` means that a Claude API refusal maps to no named category. Retrying doesn't fill the fields in; they stay `null`. Code therefore shouldn't rely on either one to recognize a refusal. Branch on `stop_reason` and display text the application wrote itself, as in this Python example:

```python
if response.stop_reason == "refusal":
    message = "Sorry, that request couldn't be completed."
```